The `sandbox.network` object, which governs network access for sandboxed commands in Claude Code, is accepted in any settings file: user (`~/.claude/settings.json`), project (`.claude/settings.json`), local (`.claude/settings.local.json`), or managed settings deployed by an organization. Three of its sub-keys are exceptions, because Claude Code reads `strictAllowlist`, `allowManagedDomainsOnly`, and `tlsTerminate` from fewer sources than the object as a whole.